An automation engineer is designing an AI agent to investigate alerts, and his first draft is a long flowchart with every branch spelled out. A teammate asks whether other teams faced the same pull toward scripting everything.

Anthropic's did. Jackie Bow, technical lead for Anthropic's Detection Platform Engineering team, said that early in the development of CLUE (Claude Looks Up Evidence), the team's Claude-powered detection and response platform, they debated how much to constrain Claude's investigation paths. In her words: "The SOAR-era instinct said: build playbooks, define every step, make the process deterministic." A playbook in that sense lays out each step in advance so the process runs the same way every time. Bow's team settled instead on limiting Claude's tools and data access while leaving its strategy open.